A travel agency runs two Claude accounts for its itinerary builder: an older direct one with Anthropic and a newer one through AWS. Before changing a setting at `platform.claude.com`, a developer wants to be sure which one is on screen. So far he has relied on sticky notes and separate browser profiles.

The Claude Console tells him directly. When he signs in by way of the AWS Console, the Claude Console is scoped to his Claude Platform on AWS organization, the one tied to the agency's AWS account. An **Account managed by AWS** indicator then appears at the bottom-left of the sidebar.

To work on the AWS-billed organization, he starts at the **Claude Platform on AWS** service page in the AWS Console, clicks **Sign in**, and confirms that the indicator is showing before he edits anything.